**Binary content and failures when reading an MCP resource**

Reading an MCP resource in the Python Agent SDK can end in several ways. If Claude Code writes binary content to disk, the file's path is reported in `blobSavedTo`. For binary content, `text` carries a note about it; for textual content, `text` carries the content itself. Both keys sit in items of the `contents` list, beside `uri` and an optional `mimeType`. If the server can't read the resource, an `error` key is present outside that list. This is the output of `ReadMcpResourceTool`.

```python
# One item of "contents"
{"uri": str, "mimeType": str | None, "text": str | None, "blobSavedTo": str | None}
```